**`session_root_dir` in Claude Code hook input**

`session_root_dir` is a field in the JSON input that Claude Code gives to hooks, the handlers that run automatically at lifecycle events. It requires Claude Code v2.1.359 or later. Its value is the absolute path of the directory that the session works from, such as the session's worktree, and it stays the same after Claude runs `cd`. For a subagent's own worktree, read `cwd` instead. Claude can move the session itself, so the field doesn't show that you approved the directory.

```json
{ "session_root_dir": "/home/user/my-project" }
```